**A report blocked by a missing sign-in**

Kwame teaches an evening web development course and tries Claude Code on a classroom laptop. He notices odd behavior, opens `/feedback`, writes a few lines and submits. Claude Code replies:

```text
Couldn't send feedback: not signed in. Run /login, then retry.
```

He presses send a few more times, assuming the classroom Wi-Fi is to blame.

The text after the colon names a different cause: this Claude Code session isn't signed in. The feedback service didn't confirm the report, so Kwame should count it as not received. The fix takes two steps in order. He runs `/login` at the Claude Code prompt, and then he sends the report again. The same steps apply if the message appears from the `/bug` or `/share` dialog.